**What number formats should cells use when Claude fills in an LBO template with the lbo-model skill?**

The lbo-model skill, part of the model-builder agent plugin in Anthropic's financial-services GitHub repository, fixes a short list of Excel number formats for leveraged buyout (LBO) models. Currency takes `$#,##0;($#,##0);"-"` or `$#,##0.0`, and the template decides which of the two applies. Percentages use `0.0%`, with one decimal. Multiples use `0.0"x"`, also one decimal. MOIC (total proceeds divided by total investment) and other detailed ratios get an extra decimal place for precision, written `0.00"x"`. Every numeric cell is right-aligned.